**Untranslated captions and transcription errors in the Zoom Video SDK**

When live transcription reports an error, the Windows example in the partner-built Zoom plugin (Anthropic's knowledge-work-plugins repository) logs which languages were involved. It receives the spoken language and the transcript language as `ILiveTranscriptionLanguage*` pointers and prints the name of each non-null one:

```cpp
if (spoken) {
    std::wcout << L"Spoken language: " << spoken->getLTTLanguageName() << std::endl;
}
```

That logic lives in `OnError`. Captions in their original language, before any translation, go to a separate handler called `OnOriginalLanguageReceived`.